`ant apply`, the `ant` CLI command (version 1.30.0 or later) that creates and updates Claude API resources from files, takes seven flags: `--dry-run`, `--yes`, `--force`, `--prune`, `--upgrade`, `--lock-file <path>` and `--verbose`. The last one has the short form `-v` and affects only the printed plan, the preview of changes that the command shows. With it, the plan also lists resources that are unchanged and prints field values in full.

```bash
ant apply --dry-run -v .
```